Does opening a Claude Managed Agents session in the browser from the command line hand credentials to the web page? It does not. The page's only counterpart is a server on `127.0.0.1` run by Anthropic's `ant` CLI, and the CLI is the party that calls the API, keeping the credentials to itself. This arrangement is the `--web` mode of `ant beta:sessions connect`, which serves the Console's session viewer locally.